**Q: My understanding is that Advantage Solutions kept Claude Enterprise limited to a pilot of about 150 people. True?**

That was only the starting point. Anthropic's case study says Advantage Solutions is scaling Claude Enterprise, the offering for putting Claude to work across an organization, from the 150-person pilot to thousands of users across the company. The pilot was led by executives and served to validate Claude before the wider deployment. Since then the rollout has expanded through marketing, communications, and other functions. It was not finished when the case study was written: the rollout is planned to continue through the end of 2026.